**Which URL shows my local session, 8080 or 8400?**

*I restarted self-hosted Claude Managed Agents with the mock sign-in provider and had to free port 8080. So is the console there? I want to watch the session I started from my terminal.*

The console is on 8400. From a browser on the machine that runs the Compose stack:

1. Go to `http://127.0.0.1:8400/`.
2. Click **Continue with SSO**.
3. Pick **alice**, who is the demo administrator.
4. Choose **Sessions** in the sidebar, and then choose your session.

The page refreshes its contents as the agent works. Remember that the mock provider issues an administrator's token to anyone able to reach it, so it suits throwaway data and nothing else.